# Replay Protocol, Weekly Metrics and CLAUDE.md Rules Compared

Anthropic's On-Call Kit (`anthropics/oncall-kit`) has Claude post first-pass incident diagnoses and leaves decisions to humans. Its `eval/replay.md` file distinguishes three mechanisms that are easy to confuse. The replay protocol runs the `triage` skill on resolved incidents using only what was knowable at detection time, then grades the result. The operational metrics are standing measures. CLAUDE.md holds the kit's rules for Claude.

| Mechanism | Subject | Timing |
|---|---|---|
| Replay protocol | Quality of diagnoses, and so of the playbooks | When a team needs triage quality as a number |
| Operational metrics | The on-call system | Weekly, regardless |
| CLAUDE.md rules | The safety property | Per incident |

**Metrics against replay.** The three metrics are on-call health, a rubber-stamp fraction and a "bad change escaped" counter. They rank above the replay score because they assess the system, whereas a grade concerns a single diagnosis.

**The gap that replay fills.** `eval/replay.md` is candid that the metrics leave something out. How well Claude triages *within* an incident is partly a matter of judgment, captured by the question "what fraction of this investigation did the human still have to do?", and it "starts out as vibes." Running the replay protocol converts that impression into a number.

**Enforcement against evaluation.** The per-incident safety property has three parts: evidence links, a human deciding mitigation, and verification against baseline. CLAUDE.md rules enforce that property. The replay evaluation does not, so a replay score should not be read as the thing that upholds it.